Exercise 1 of the ramp onboarding skill, in Anthropic's legal-clinic plugin (anthropics/claude-for-legal), is a low-stakes practice intake with a fake client and real tools. The student runs `/client-intake` and interviews Claude, which the skill has play a made-up client in a hypothetical suited to the clinic's practice area. In the skill's housing-clinic example, the student checks whether the case summary caught the habitability defense. The debrief covers what the intake caught, what the student should have probed deeper on, and what gets flagged for the professor.